Nadia's scheduled script printed its cost line and then crashed with an uncaught exception on the night it ran out of its dollar allowance.

That order is normal for the Claude Agent SDK. A single-shot `query()` first yields an error result, such as `error_max_budget_usd`, and then raises in Python or throws in TypeScript. The result message, with `subtype` and `total_cost_usd`, reaches the loop before the error handler runs. Nadia wraps the loop in try/except (try/catch in TypeScript):

```python
import asyncio
from claude_agent_sdk import query, ClaudeAgentOptions, ResultMessage

async def main():
    try:
        async for message in query(
            prompt="Audit every service in this repo",
            options=ClaudeAgentOptions(max_budget_usd=5.0),
        ):
            if isinstance(message, ResultMessage):
                print(f"{message.subtype}: ${message.total_cost_usd}")
    except Exception as error:
        print(f"Session ended with an error: {error}")

asyncio.run(main())
```

The spend cap behaves this way in Python SDK v0.2.127 and TypeScript SDK v0.3.219 and later.